**A reconciliation check that fails at noon**

A wildlife charity's developer appends Claude Enterprise costs to a ledger every few hours and checks that the by-product sum equals the by-person sum. The check fails for the current day, and older days slowly inflate.

Both symptoms come from late attribution in the Claude Enterprise Analytics API. Some usage and cost from the most recent hours has no product and no user yet. A report grouped by `product` shows it under `product: null`, while `user_usage_report` and `user_cost_report` leave it out. A later data refresh assigns the product, plus the user if there is one.

Appending keeps the old `null` row beside the newly attributed one, counting the same cost twice. When requesting recent days again, the job should delete the stored rows for those days and insert the new response. The equality check should skip recent hours.